**Position of the per-message effort message and the starting turn**

The per-message effort `system` message (Claude API, beta) carries a new level in `output_config.effort`, and its position in `messages` decides which turn first uses that level. There are two cases:

- Placed directly after a `user` turn with new input, it applies to Claude's reply to that same turn.
- Placed anywhere else, for example after an `assistant` turn, it takes effect at the next `user` turn with new input.